**Page density in an initiation report**

Coverage of 60-80% of each page is the density target for an equity research report built with the initiating-coverage skill in Anthropic's anthropics/financial-services repository. Reaching it involves putting text and visuals together on every page, spreading charts among the paragraphs so they are not clustered, and using tables to interrupt long runs of prose. The chart minimum is an average of one per page, stated as 25-35+ charts. These rules elaborate the idea that good research is text-dense and heavily illustrated, which the skill's Task 5 reference labels Critical Principle 1.